# Three tickets and one to delete: planning the start of EFS setup

A backlog for offering Enterprise Frontier Safeguards (EFS) to customers on Claude Platform on AWS or Claude Models on Google Cloud (Anthropic managed) can open with the tickets below. They assume an approved company.

**Delete: "Request access to EFS"**

An approved company skips this on both platforms, because no access request is needed. The first real task is accepting the terms.

**Ticket 1: Accept the EFS terms**

- Owner: an admin.
- Start at the Claude Console's Grants or Programs page, https://platform.claude.com/settings/grants, and click **Open Verification Portal**.
- Continue with the acceptance instructions for the platform in use. Claude Platform on AWS has one set, and Claude Models on Google Cloud (Anthropic managed) has another.
- Done when: the terms are accepted.

**Ticket 2: Ask the Anthropic account team for the remaining steps**

- Depends on: Ticket 1, since the terms come first and the account team contact comes second.
- Done when: the team has provided the remaining setup steps and has confirmed that the organization can offer EFS to its customers.

**Ticket 3: Carry out the remaining setup**

- Depends on: the confirmation in Ticket 2.
- Leave the detailed tasks blank until the account team supplies them.

The dependency on Ticket 3 is easy to draw wrongly. Linking it to Ticket 1 would let work begin as soon as the admin accepts the terms, which is too early. Having the list of steps in hand is also insufficient. The work starts only after the account team says that the organization can offer EFS to its customers.